**My tool policy needs the user's original question. How do I get it during a tool call?**

*The frame shows only Claude's reply.*

It came earlier. With Inference hooks (for Claude Enterprise organizations), the prompt frame sent before that model call carried the conversation, so the tool call frame omits it. Where `session_id` is set, both frames share it; `request_id` is opaque and separate for each.

The tool call frame's `messages` holds the `assistant` message Claude just produced: any `text` blocks plus one `tool_use` block per listed call, in the model's order. Take the final entry, since the protocol may later put earlier messages in front of it. In Python:

```python
latest = frame["messages"][-1]
calls = [b for b in latest["content"] if b["type"] == "tool_use"]
```